Wei is a developer building a parser for her company's Claude Enterprise audit log export, and her code fails because it expects the same extra fields on every chat-related row.

The three conversation events differ. `conversation_renamed`, written when a conversation is renamed, lists one event info field: `new_name`, the new name for the conversation. `conversation_created` and `conversation_deleted` list no event info fields at all. Wei's parser should look in the `event_info` column for `new_name` only on rename rows and identify the chat in all three cases through `entity_info`, whose type is `chat_conversation`.

She shouldn't build reports around chat names, because titles and content of chats are not available in audit log exports; only unique identifiers are exported. Audit logs are available to Enterprise organizations, exported by Owners and Primary Owners.